The morning after sending entries to the accounting system, a finance systems administrator hears that some never arrived. He needs to see which ones failed and why. The TRES Finance ERP Post-Sync report (POST_SYNC_JOURNAL) is the export to check, and the tres-report-analyzer skill in the TRES Finance plugin for Claude Code has a playbook entry for its raw_data tab. Claude is told to break down the Sync Status column into counts of Synced, Failed and Pending, and to list all failed syncs together with their error messages, which gives the administrator the list he needs. The checklist also asks for the date range of synced entries and for verification that total debits equal total credits across all synced entries.